**Nothing is lost after clearing the conversation**

Ingrid ran `/clear` in Claude Code and then realized she still needed the earlier discussion about her invoice parser. She had started pasting conversations into a notes file as insurance against this.

The notes file is unnecessary. A session is a conversation tied to the current directory, and running `/clear` starts a new session while the previous one stays stored. Ingrid gets it back through `/resume`.

Claude Code offers other ways to handle sessions too. To resume one from the command line, she runs:

```
claude -c
```

To try a riskier parser design while keeping the discussion so far, she can fork with `--fork-session`, which preserves the history under a new session ID. She can also run sessions in parallel across terminals, one for each design.